Setting up IAM for a recipe app's meal-planning agent, a developer writes a single policy and attaches it in two places: to the role her backend uses to call Amazon Bedrock, and to the role the agent runs under. She copied the policy from an older Bedrock project and assumes it covers both.

Claude Managed Agents on Amazon Bedrock (beta) involves two roles whose permission needs differ. One role's credentials sign the requests that her code sends. The other is the session's role, named by the agent's `execution_identity` unless the session names a different one.

Claude Managed Agents also has `bedrock:` IAM actions of its own, so the older policy needs checking against them. She writes a policy for each role using AWS's guide to Claude Managed Agents, which lists the permissions for both: https://docs.aws.amazon.com/bedrock/latest/userguide/claude-managed-agents-bedrock.html.